If a Claude Cowork user finds they can run a plugin but not edit it, that is the expected behavior for one their company distributed. Changes reach teammates from the plugin's maintainer. What a teammate can do is use the plugin or switch it off, and switching off is unavailable when the plugin was published as Required. These rules apply to plugins shared through an organization's private marketplace, the admin-managed catalog of company-approved plugins.